**Does zero data retention cover Claude Managed Agents? And do session transcripts vanish when a session ends?**

Claude Managed Agents (beta) is not eligible for zero data retention, or ZDR. There is a single exception: self-hosted Managed Agents under Legacy ZDR. As for transcripts, they don't disappear on their own. A Managed Agents session is a stateful resource, and its transcript persists until you delete it, so removing it is an action you take. The not-eligible status applies to the `/v1/agents`, `/v1/sessions` and `/v1/environments` endpoints, which include the resources where you configure permission policies for an agent's tools.